**Cursors in `tasks/list` (MCP SEP-1686)**

A `tasks/list` cursor is the pagination token used when listing tasks under SEP-1686 (Tasks), the Model Context Protocol proposal created 2025-10-20. A response carries `nextCursor` when more tasks are available, and the request accepts an optional `cursor` string. Requestors, the parties that send task requests, MUST treat these cursors as opaque tokens. Parsing a cursor is not allowed, and neither is modifying one. The proposal documents the experimental tasks feature of the `2025-11-25` specification as a historical record, so the current specification holds the authoritative requirements.